**Reaching git, databases, and internal APIs without handing over secrets**

A Claude Code or Agent SDK agent often has to do more than sample from the Claude API: it may need to authenticate to a git repository, a database, or an internal API. The difficulty is granting that access without exposing the credentials themselves. Two main approaches solve it. One puts an MCP server or custom tool between the agent and the service, and is called the custom tools approach. The other sends the agent's HTTPS requests to a proxy that decrypts and modifies them in transit, and is called traffic forwarding through a TLS-terminating proxy.